**Q: My dashboard lists subagent tasks as they start. Can it tell which ones run in the background and how deeply they are nested? I'm on the Claude Agent SDK for TypeScript.**

Yes, if you are on version 0.3.238 or later. That release of the Claude Agent SDK for TypeScript added two fields to the `task_started` events emitted for subagent tasks: `is_backgrounded` and `spawn_depth`. Read `is_backgrounded` for the background question and `spawn_depth` for the depth question.

The two fields differ in reach. `is_backgrounded` also appears on `task_started` events for background Bash tasks, so one check covers both kinds of background work. `spawn_depth` was added for subagent tasks, so don't build your Bash task rows around it.